Claude Code desktop theming, which lets mods set the Code tab's colors and backdrop, carries three labels in Anthropic's Claude changelog. Its Feature is listed as Plugins, its Surface as Desktop, and its Department as Engineering. The changelog entry with these labels is titled "Theme Claude Code on desktop".